Before a new matter is created in the commercial-legal plugin of Anthropic's claude-for-legal repository, its name is checked against both open and closed matters. Claude is instructed to look in `matters/<slug>/` and in `matters/_archived/<slug>/`, and to request another name if either already exists. That name is the matter's slug, a lowercase, hyphenated identifier like `vendor-xyz-nda`, and the check is the first step of `new <slug>` in the `matter-workspace` skill.